**Is the `reason` on an MCP cancellation useful for anything? And does my app need to show users that something was cancelled?**

Both points are covered as recommendations in version 2026-07-28 of the Model Context Protocol (MCP) specification. Clients and servers alike SHOULD log cancellation reasons for debugging. The reason is the optional `reason` string in the params of a `notifications/cancelled` notification, such as "User requested cancellation", and it can be logged or displayed. Since it is optional, some notifications will arrive without one.

As for the interface, application UIs SHOULD indicate when cancellation is requested. If a user stops an in-progress request in your app, show that the cancellation was requested.